Merchandisers at a fashion retailer want to see "Compare size charts" on screen when an agent reaches that stage of a supplier audit. The stage event that the developer receives carries only an ID.

In Claude Managed Agents (beta), the audit is a workflow run, a multi-agent program executed in the background, and its stages are phases. Names arrive once, in the `phases` list of `workflow_run.created`. Store them under the pair of run ID and phase ID, then look them up later. In Python, while looping over the session's stream events:

```python
phase_names = {}

for event in stream:
    match event.type:
        case "workflow_run.created":
            for phase in event.phases:
                phase_names[event.workflow_run_id, phase.id] = phase.name
        case "workflow_run.phase_started":
            phase_id = event.workflow_run_phase_id
            key = (event.workflow_run_id, phase_id)
            print(f"  Phase: {phase_names.get(key, phase_id)}")
```

The fallback to the raw ID matters, because the API doesn't guarantee that `workflow_run_phase_id` matches an `id` in `phases`.